**Q: I've been told never to sum distinct counts across days. Is the weekly Claude Code session number in List User Activity inflated by double-counting?**

In practice it is not. The field is `claude_code_metrics.core_metrics.distinct_session_count`, the number of distinct Claude Code sessions, returned by the beta endpoint `GET /v1/organizations/analytics/users` (Claude Enterprise plan, API key with the `read:analytics` scope).

On aggregated rows and in date-range mode, which starts when you send `starting_date`, the value is the sum of per-day distinct counts. Summing would overcount only a session that appeared on more than one day. A Claude Code session essentially never spans a UTC day, so the sum is in practice the true distinct count. The type is number or null, so your code should handle a null value.